# Request triage with Claude Tag in Slack

An intake channel is a Slack channel where people post questions and someone has to answer or route each one. Typical examples are #ask-it, #design-requests and #legal-help. Claude Tag can take on this work after two setup messages, pasted into the channel in order. The first gives Claude a standing role, and the second schedules a weekly rollup.

From then on, when a requester tags `@Claude` on a request, Claude replies in that request's thread. It answers what it can, flags duplicates, and routes whatever remains. The weekly rollup appears as a top-level post in the same channel and sweeps up requests that nobody tagged.

No connection to an outside app is required, because triage runs on Slack content alone. Two kinds of connection extend it. With a knowledge and docs connection, such as Google Drive or Notion, Claude can read past decisions or a runbook (the team's document of settled answers) kept in a doc. With an issue tracking connection, such as Linear or Jira, routed items can be filed as tickets. To find out what a channel already has, ask in that channel:

```text
@Claude what can you access from this channel?
```

If something is missing, an admin can add the connection.

Claude's answers come from what the channel has already settled: its channel memory, where things saved for the channel are kept, and the channel's own past threads. As people's corrections land in channel memory, the routing becomes more accurate.